Before approving a new Claude add-on, a platform administrator at a consulting company keeps a simple inventory: what each package contains and which outside addresses it talks to. A developer has asked for the DevExpress document plugin, so the administrator needs that line filled in.

The DevExpress Office & PDF File API plugin, listed in the Claude marketplace, includes a component called Dxdocs. According to the listing's "What's included" list, Dxdocs connects to api.devexpress.com. That is the host the administrator records. The same list also shows the plugin's skills, each named with the prefix `devexpress-office-file-api-`, such as `devexpress-office-file-api-barcode` and `devexpress-office-file-api-pdf`. Dxdocs appears as its own entry above those skills, and it is the entry for which the listing states a connection.